`/chronology` is the command for the chronology skill in the litigation-legal plugin of Anthropic's anthropics/claude-for-legal repository. Its argument hint reads:

```
[slug] [--format=working|sof|witness-[name]]
```

The `slug` identifies the matter whose timeline is being built. The `--format` flag selects one of three outputs: `working` for a working timeline, `sof` for a statement-of-facts (SoF) variant, or `witness-[name]` for a timeline specific to one witness.